Unified Claude is Anthropic's name for a single place that holds both chat and Cowork. On October 8, 2026, Anthropic announced in its claude.com changelog that unified Claude was available in public beta. The beta was opt-in: admins on Team and Enterprise plans could choose to enroll their organizations. The changelog entry carried the title "Unified Claude is now available in beta" and was filed under the IT and admins department.